Pinning to a tag or commit is the recommended practice when building on Model Context Protocol (MCP) work that may become incompatible between revisions. An implementation written against one revision can fail to interoperate with a later one, and the extension itself could be archived or removed, since Core Maintainers keep that ability as part of their oversight. These conditions apply to Experimental MCP extensions, the earliest of the three lifecycle stages (Experimental, Beta and Stable).